`allowedMcpServers` is the Claude Code setting that allowlists which MCP (Model Context Protocol) servers users can add. It can go in any settings file: user, project, local or managed. A companion key, `allowManagedMcpServersOnly`, makes the managed MCP allowlist the only one that applies. That second key belongs only in managed settings, which are the settings an organization deploys.